**Q: I'm planning a document pipeline and was going to chain one tool for text, another for tables and a third for charts, then use Claude only for the final summary. Is all that necessary?**

Try sending the PDFs straight to Claude first. Through the Claude API, Claude can analyze a PDF's text, its embedded images and charts, its tables and their data relationships, and its structure and formatting. Because it covers all of these, Claude can serve essentially as a one-stop solution for extracting information from PDF documents, whether you need summaries, data analysis or specific content extraction. The `"document"` content block carrying the base64-encoded PDF stays the same for each job, and the text block with your instruction determines which one Claude performs.